The known limitations of the Claude Enterprise Analytics API, which reports engagement, adoption, and cost data for Claude Enterprise organizations, include three causes of undercounting. First, the API returns no Claude Code activity for usage that goes through Amazon Bedrock. Second, when an organization uses customer-managed encryption keys (CMEK), Anthropic leaves some Claude Code and Cowork details out of its usage analytics, so certain counts can be zero or lower than actual use. Third, several connector counts miss use in Cowork cloud sessions, which run in Anthropic-managed environments instead of on the user's machine.